**Does the org-wide plugin off switch reach the Claude Science desktop app, or just claude.ai?**

It reaches Claude Science too. When an Owner of a Claude Team or Enterprise organization turns off the switch for plugins and skills under **Policy** in **Organization settings**, the Claude Science desktop app stops getting two things: your organization's plugins and the skills from claude.ai.

Claude Science is one of several places that the switch affects. It also changes what members get in claude.ai, Cowork, the **Code** tab of Claude Desktop and the Claude Code command line. If your goal is only to stop plugins syncing into Claude Code, set `syncClaudeAiPlugins` to `false` in Claude Code managed settings instead.